No credit card is needed to start, and a new account is placed on the free plan. Signing in is done either through Google or by using a code that arrives by email. Those are the account terms given in the Claude marketplace listing for Ample Computer, a plugin for hosting that Claude runs on the user's behalf.